Claude Mythos 5.2, 5.1 and 5 are the difference between two Claude API model lists for safety-classifier declines: they appear for the Messages API but not for agent sessions. An agent session can go idle with a `stop_reason` or `stop_details` of type `refusal` on Claude Haiku 5.5, Claude Sonnet 5.5 and 5.6, Claude Opus 5, 5.5 and 5.6, and Claude Fable 5, 5.1 and 5.2. This is classifier refusal support in Managed Agents, and its status is beta.